Folders show up alongside files when a Claude Managed Agents memory store (public beta) is listed hierarchically. A memory store holds small text files addressed by path, and the Python SDK call `client.beta.memory_stores.memories.list(store_id, ...)` reports both the files and the directory-like nodes above them. The files arrive as `Memory` entries whose `type` is `"memory"`. A directory-like node has a `path` and nothing more to describe it, its `type` is `"memory_prefix"`, and the object is called `MemoryPrefix`.